**What a list of SDK features leaves unsaid**

Knowing which features a Model Context Protocol (MCP) SDK supports does not tell a developer how committed its maintainers are, what quality standards it follows, or what support to expect. Those three gaps were the reason a feature matrix was judged insufficient by itself. The approach chosen paired feature support with quality guarantees in a three-tier classification. It was set out in SEP-1730 (SDKs Tiering System, 2025-10-29), which listed the feature-matrix-only option among its rejected alternatives.